Auditable messages are a security mitigation in MCP Apps, the Model Context Protocol (MCP) extension for interactive user interfaces. The term means that all communication from a UI to its host application goes through JSON-RPC, which can be logged. SEP-1865, created on 2025-11-21, included this among its mitigations for hosting UI content from potentially untrusted MCP servers. With Final status, the proposal stands as a historical record and leaves out protocol changes made after it was accepted.